No deltas follow once the output of an API-executed tool shows up in a streamed Claude response. A client can read the full content from the opening `content_block_start` event, since that one event already holds all of it. This all-at-once delivery belongs to server tool result blocks, for example `web_search_tool_result` for web search. Some server tools differ in their event names, and for those cases the individual tool pages are the place to look.